An engineer who builds kiosk software for conference rooms gets her code through the compiler, but the final step that joins it to the meeting library has nothing to link against. The Zoom plugin's skill for the Zoom Meeting SDK for Windows, published in Anthropic's knowledge-work-plugins repository, sets two linker options in the Visual Studio project. One says where to look, and the other names the file.

Under Project Properties → Linker → General → Additional Library Directories she enters:

```
$(SolutionDir)SDK\$(PlatformTarget)\lib
```

Under Project Properties → Linker → Input → Additional Dependencies she adds:

```
sdk.lib
```

These match the skill's project layout, in which the `SDK` directory has `x64` and `x86` subfolders and each keeps `sdk.lib` in its `lib` folder.